A platform engineer named Devesh has Kong in front of his company's models. Claude Desktop users will soon sign in through Okta, and he has to decide how the gateway tells a genuine employee token from any other token.

With single sign-on, Claude Desktop sends a per-user token on every request, and the gateway's JSON Web Token (JWT) validation checks it. Devesh sets three values:

- **JWKS URL**, the address of Okta's signing keys: `https://YOUR_ORG.okta.com/oauth2/v1/keys`. With a custom Okta authorization server, he instead uses the `jwks_uri` value from that server's metadata document.
- **Audience**: the client ID of the Okta application registered for Claude Desktop.
- **Issuer**: the same **Issuer URL** entered in Claude Desktop's **Gateway SSO IdP (OIDC)** settings.

Envoy, Azure API Management and LiteLLM can validate these tokens too, using the same three values.